Three months into a Claude rollout, a learning and development manager has to tell leadership whether staff have taken it up. She has been sending a monthly survey and typing the answers into a chart, and a data engineer has offered to automate the report if real numbers can be fetched by code.

Because their company is on the Claude Enterprise plan, the engineer can use the Analytics API. It gives programmatic access to aggregated engagement and adoption metrics for the organization, which is the information the manager's report needs. Enterprise includes it among the features added on top of the Team plan.

The engineer shouldn't confuse it with the Compliance API, a separate Enterprise feature that exposes activity logs, chat histories, and file content, filtered by user and time range.